Fatima is returning a borrowed laptop on which she connected Claude Code to her issue tracker and a few other tool servers. She wants to know whether signing out also ends those connections.

Claude Code 2.1.347 changed `/logout` and `claude auth logout` to ask MCP servers, the servers that connect tools to Claude Code, to revoke recently used logins where possible. The release also added a warning to both commands that names the MCP server logins that could not be revoked.

```bash
claude auth logout
```

There is a side effect to expect: some servers also sign you out on your other computers. Fatima runs the command, reads the warning to learn which logins were not revoked, and expects that she may have to sign in to some servers again on her own desktop.